Seeing the same model listed twice in the Claude Desktop model picker on Claude for Government happens before version 2.31226.0, for models that can keep about one million tokens (short pieces of text) in view. To be certain you get that larger window, look at which of the two entries is selected as you begin a new conversation or task. The one you want is marked **1M context window**, shortened to **1M** in Code.